"v6 shortened the greeting and test barely moved." That sentence is the whole summary a ski-resort FAQ bot's developer got back after six rounds of tuning the Claude app, and it says nothing about the five earlier changes.

In the Claude API eval hill-climbing loop (`/claude-api hillclimb`), each round's variant has its own `vN/` directory, and `narrative.md` carries a running executive summary. That summary has to cover every harness change and its effect so far, not just the newest round. To write it, the model reads all of the `vN/change.md` files, which hold each round's rationale, and all of the `vN/summary.json` files, which hold each round's aggregate result. From those it writes one short paragraph naming the variant that currently wins and why, rewritten after each scored round.